# How to write an MCP tool definition

These steps follow the Model Context Protocol (MCP) specification, version 2026-07-28. A tool definition is the object that a server returns for each tool in its `tools/list` response.

**1. Choose a `name`.** This is the tool's unique identifier. It SHOULD be between 1 and 128 characters long, inclusive, and SHOULD be treated as case-sensitive. Stay with ASCII letters (A-Z, a-z), digits (0-9), underscore, hyphen and dot, and leave out spaces, commas and other special characters. `getUser`, `DATA_EXPORT_v2` and `admin.tools.list` are all valid.

**2. Write the `inputSchema`.** It is a JSON Schema that describes the parameters the tool expects. It MUST be a valid JSON Schema object, so `null` is never acceptable. Without a `$schema` field, it is read as JSON Schema 2020-12.

**3. Handle the case of no parameters.** Such a tool still needs a schema object. The recommended form is `{ "type": "object", "additionalProperties": false }`, which accepts only an empty object. The shorter `{ "type": "object" }` is valid too, but it accepts any object, including one with properties.

**4. Add optional fields as needed.**

| Field | Purpose |
|---|---|
| `title` | Human-readable name for display |
| `description` | Human-readable account of what the tool does |
| `icons` | Array of icons for user interfaces |
| `outputSchema` | JSON Schema of the expected output, also 2020-12 when `$schema` is absent |
| `annotations` | Properties that describe the tool's behavior |

A finished definition for a tool that takes no arguments:

```json
{
  "name": "admin.tools.list",
  "title": "List Admin Tools",
  "description": "List the available admin tools",
  "inputSchema": {
    "type": "object",
    "additionalProperties": false
  }
}
```